`batch.RequestCounts.Processing` is the count a Go program can print while it polls Claude's Message Batches API. In the Anthropic Go SDK, each pass of the loop refreshes `batch` with `Get`, checks the error, and breaks when `ProcessingStatus` equals `anthropic.MessageBatchProcessingStatusEnded`. Otherwise it reports the count and sleeps for 60 seconds before asking again.

```go
for {
    batch, err = client.Messages.Batches.Get(ctx, batch.ID, anthropic.MessageBatchGetParams{})
    if err != nil {
        log.Fatal(err)
    }
    if batch.ProcessingStatus == anthropic.MessageBatchProcessingStatusEnded {
        break
    }
    fmt.Println("processing:", batch.RequestCounts.Processing)
    time.Sleep(60 * time.Second)
}
```